**Contributor Ladder and Governance in MCP**

The Contributor Ladder is the Model Context Protocol (MCP) project's guide for contributors who want to take on a bigger role. Its Member role, for example, lists the requirements for joining the `modelcontextprotocol` GitHub organization and who sponsors a new member. Governance is a separate document with a different job: it covers who decides what in the project.